**Direct and SCIM groups compared in `anthropic_rbac_groups`**

RBAC (role-based access control) Groups can come into being in two ways, and the `anthropic_rbac_groups` data source of the Anthropic Terraform provider, currently in public beta, reports which way applied to each group. The attribute that does so is `source_type`, a String with exactly two available values.

| | `"direct"` | `"scim"` |
|---|---|---|
| How the group was created | Created directly | Provisioned by the identity provider |
| Where it came from | For example, the organization's admin settings | The identity provider |

The schema describes both kinds of group with one shape. Every entry in the data source's `items` list has six read-only attributes: `created_at`, `id`, `name`, `role_ids`, `source_type` and `updated_at`.

Two other pairs of attributes in that shape are worth setting side by side.

**`id` and `name`.** Both are Strings. `id` is the ID of the RBAC Group, while `name` is the group's name. Names are not uniqueness-enforced, so a name alone does not guarantee that it refers to a single group.

**`created_at` and `updated_at`.** These are also Strings, each holding an RFC 3339 timestamp. The first gives the time at which the group was created, and the second gives the time of its last update.

Read together, `source_type` answers how a group was created and `created_at` answers when.